An indie publisher's translation script worked well on short chapters. To fit longer ones, the developer raised the output limit sharply on an ordinary `client.messages.create()` call, and now Python reports a `ValueError` where the translation should be.

The exception comes from a guard in the Claude API Python SDK. When a non-streaming request has a large `max_tokens` and the SDK estimates that it will exceed about 10 minutes, the SDK refuses it and raises `ValueError`. The reason is that idle connections drop. The guard acts on an estimate of the duration.

Moving the call to the streaming helper suppresses the guard and still yields the whole translation:

```python
with client.messages.stream(
    model="claude-opus-5-6",
    max_tokens=64000,
    messages=[{"role": "user", "content": chapter_prompt}]
) as stream:
    final_message = stream.get_final_message()
```

Here `chapter_prompt` is the script's own text holding the chapter and the translation request.